One Claude apps gateway at an engineering firm serves two teams. One team works with Amazon Bedrock in AWS GovCloud (US), the other with an upstream outside it, and both upstreams appear in the same `gateway.yaml`. The operator assumed each team's traffic would stay where it started.

That isn't guaranteed. When a gateway has upstreams outside GovCloud as well, a developer's whole conversation can go to one of them without notice.

To prevent it, the operator gives every upstream a `groups` list, not only the GovCloud one. She then arranges the lists so each developer's groups appear on upstreams that are all inside GovCloud or all outside it. This requires Claude Code v2.1.314 or later on the gateway server.